An `output_format=` argument found during an upgrade of the `anthropic` Python SDK from 0.x to 1.x is judged by its value. This argument describes the structured output requested from Claude. When the value is a dict literal such as `{"type": "json_schema", ...}`, it has to move into `output_config={"format": {...}}`. When the value is a class name passed to a helper such as `parse()`, the line stays exactly as written.

```python
# 0.x dict literal: migrate
client.beta.messages.create(..., output_format={"type": "json_schema", "schema": schema})
# 1.x
client.beta.messages.create(..., output_config={"format": {"type": "json_schema", "schema": schema}})

# Class name: same in 0.x and 1.x
client.beta.messages.parse(..., output_format=Ticket)
```